The example `SKILL.md` generated by the `data-context-extractor` skill, part of the `data` plugin in anthropics/knowledge-work-plugins, has seven headed parts after its frontmatter and title. In order they are SQL Dialect (given as "SQL Dialect: Snowflake" for the fictional company ShopCo), Entity Disambiguation, Business Terminology, Standard Filters, Key Metrics, Knowledge Base Navigation and Common Query Patterns.